Requests to the Claude Messages API endpoint `/v1/messages` that set `display: "titles"` in the `thinking` field are eligible for zero data retention, abbreviated ZDR, although Covered Models are subject to restrictions. That display value turns on thinking titles, the beta status lines that stream during Claude's reasoning. Using them requires a streamed request and the `thinking-display-titles-2026-12-01` beta header.